**Q: I maintain a model picker in a Ruby app. Can the Anthropic Ruby SDK tell me a model's lifecycle stage, or whether it supports web search, so I can stop hardcoding that?**

Version 1.77.0 of the Anthropic Ruby SDK, released on 2026-10-07, added several things that help here. The `/v1/models` endpoint gained lifecycle stage fields and a lifecycle stage filter, so you can both read a model's stage and narrow the list by it. Model objects gained a `line` field. Model capabilities were extended to cover web search support and code execution support.

With 1.77.0 or later, your picker can read those values from the model data that the SDK returns.